# Timeline of a Hardware Buddy connection

A device paired with Claude for macOS or Windows over the Hardware Buddy BLE Protocol (anthropics/claude-desktop-buddy repository) receives traffic on several schedules.

**On connect.** Two one-shot messages arrive. A time sync gives epoch seconds followed by the timezone offset in seconds, and an owner message gives the user's first name from their account:

```json
{ "time": [1775731234, -25200] }
{ "cmd": "owner", "name": "Felix" }
```

**Whenever something changes.** The desktop app sends a heartbeat snapshot, a JSON object describing its sessions and token counts.

**Every couple of seconds.** The desktop polls `{"cmd":"status"}` to fill the stats panel of the Hardware Buddy window. The device answers with `{"ack":"status","ok":true,"data":{...}}`. Its `data` object can hold `name`, `sec`, `bat` (`pct`, `mV`, `mA`, `usb`), `sys` (`up`, `heap`) and `stats` (`appr`, `deny`, `vel`, `nap`, `lvl`). Any field the device doesn't have may be left out, and a `bat.mA` below zero signals charging.

**Every 10 seconds.** A keepalive goes out in addition to the change-driven snapshots.

**After about 30 seconds without a snapshot.** The device should treat the connection as dead. Because the bridge auto-reconnects in the background once a device is paired, the Hardware Buddy window is needed only for initial pairing, the stats panel or the folder drop target.

**At local midnight.** The snapshot's `tokens_today` field resets. It counts output tokens since local midnight, so it works as a daily counter.

**Across an app restart.** The `tokens_today` value is persisted and survives. The other counter, `tokens`, covers cumulative output tokens only since the desktop app started.